An innovation manager has more AI ideas than budget and needs a way to decide which deserve a wider rollout. Ben Flusberg, Chief Data Officer at Cox Automotive, described his company's method in Anthropic's case study on its use of Claude in Amazon Bedrock: "Driving value for our customers and for consumers is our North Star. We seek ways to improve processes using data and AI, and then we prove it out through rapid prototyping." Value for customers and consumers is the guide, process improvements are the target, and quick prototypes supply the proof. The case study says this focused experimentation allows Cox Automotive to move from successful pilots to broader implementations, supported by investment in a data-driven culture of testing and learning.